**Q: Came back from a long weekend and `claude remote-control` had exited with `Poll: Authentication failed (401)`. How do I get it back?**

That error means the Claude Code Remote Control server still couldn't sign in after its connection's credential expired, so it stopped. Look in the same terminal for the warning that begins `Remote Control could not renew this computer's connection`. Its second sentence says how to sign in, for example ``Run `claude /login` to sign in again.`` Do what it says. Signing in is only half of the fix once the server has stopped: go to the terminal where it exited and start it again.

```text
claude remote-control
```